Admin rights over a Claude Platform organization matter when a different Verification Portal profile is already in charge of it. If you hold an admin sign-in for that organization, use it. If you don't, Anthropic support is the other route, at https://support.claude.com/en/articles/9015913-how-to-get-support. These are the remedies for the case where refreshing a linked cloud account in the Verification Portal returns “The Claude Platform organization on this account is already managed under another Verification Portal profile”.